**Can a shop that lives entirely in AWS use Claude Managed Agents without going to Anthropic's API directly?**

Yes, and by two routes: Claude Managed Agents is available through Amazon Bedrock and through Claude Platform on AWS. The full list of places to use it is the first-party Claude API plus three cloud platforms:

- Amazon Bedrock
- Claude Platform on AWS
- Claude Models on Google Cloud (Anthropic managed)

Microsoft Foundry and Claude Models on Google Cloud (Google managed) are not on that list. The Claude API's Agents, Sessions, and Environments APIs, which define agent configurations, run stateful sessions in managed cloud sandboxes, and configure sandbox templates, are in beta. Feature availability varies by platform, so verify the features you need on the one you pick.